Worried that new software needs a fresh start, an engineer at a bike rental company plans to upgrade the checker for Anthropic's access records into an empty directory, timed for the exact day the entry format changes. Neither step is needed.

To upgrade `axt-verify`, Anthropic's verifier for the Access Transparency transparency log (beta), for a new leaf version (a new set of entry fields), install the newest release as before, using Go 1.27 or newer:

```bash
go install github.com/anthropics/axt-verify/cmd/axt-verify@latest
```

Keep running it with the same `--org`, the same `--state` file and the same schedule. Upgrading early is safe: the newer release also rebuilds earlier leaf versions, so it verifies the log as before until the log starts writing the new version. If you might roll back, copy the state file before the newer release's first run.